**`tool_result` content with search results: no mixing**

In the Claude API, a `tool_result` block returns a custom tool's output to Claude through its `content` array. Once one entry in that array is a `search_result` block (citable text with a source and title), every entry must be a `search_result`. Adding another block type to the same tool result causes a validation error. The `tool_result` below is invalid because a `text` block follows the search result:

```json
{
  "type": "tool_result",
  "tool_use_id": "toolu_01A09q90qw90lq917835lq9",
  "content": [
    {
      "type": "search_result",
      "source": "https://docs.company.com/pricing",
      "title": "Pricing Plans",
      "content": [{ "type": "text", "text": "The Starter plan is $10 per user per month." }],
      "citations": { "enabled": true }
    },
    { "type": "text", "text": "One match found." }
  ]
}
```